Scores for a podcast show-notes generator on the Claude API shift depending on which teammate does the grading. The test instruction says only "write a good summary of this episode."

The check to apply to each eval case is whether its success criteria are unambiguous: would two independent domain experts, shown the same output, agree on pass versus fail? "Good" leaves room for reasonable disagreement, so the resulting score reflects the grader's opinion as much as the model's capability.

The team can take a sample of twenty to fifty cases and put that two-expert question to each one. Where the experts would split, the criteria get rewritten around things both could verify, for example that the notes name every guest and list each topic discussed. The rewrite should not swing to a step-by-step recipe, because an over-specified prompt leaves the model nothing to decide.